The month-end-prep skill, part of Anthropic's Small Business plugin in the GitHub repository anthropics/knowledge-work-plugins, treats accounting ledgers as peers. Its reference file `v2_sources.md` lists five of them: MYOB, NetSuite, QuickBooks, Xero and Zoho Books. Whichever one is connected runs the month-end close. The ledgers differ in the data they supply, but the close sequence and the close packet (the report forwarded to accountants and lenders) stay the same.